**Q: The Box connector in Claude is just a file search, isn't it? I assume I still have to leave the chat to read the document.**

It does more than search, and you can view the document without leaving. Anthropic's January 26, 2026 announcement describes the Box interactive connector as letting you search for files, preview documents inline, and then extract insights and ask questions about your content. The inline preview means that the document is shown within the Claude conversation. Box is one of the tools delivered through MCP Apps, an extension to the Model Context Protocol that lets a tool present a rich user interface inside an AI product such as Claude.